When someone wants to adopt a new AI tool or try a new use case, a policy can name the approver for each, explain how to file the review request and state the SLA; those points make up Approval and review. Telling others about AI use is a separate topic, Disclosure, which extends to courts, counterparties, employees, end users of an AI feature and, for firms, clients. Both are selectable sections, numbered 3 and 4, in the checklist of the policy-starter skill from the ai-governance-legal plugin in Anthropic's claude-for-legal repository.